When the gap in an agent built on Claude Managed Agents (beta) is knowledge of how work gets done in a particular domain, adjusting its tool permissions is not the matching feature. What fits is a way to attach expertise for domain-specific workflows to the agent, in a form that is based on the filesystem and can be used again. Managed Agents calls this feature Skills.